**Printing Claude's reasoning separately from its answer in Ruby**

*I'd like to ask Claude Opus 5.6 a maths question with thinking on, then label the reasoning and the reply differently in my output. How do I request that and tell the pieces apart?*

With the Anthropic Ruby SDK, request adaptive thinking by passing `thinking: { type: "adaptive" }` to `client.messages.create`, then switch on each block's type:

```ruby
message = client.messages.create(
  model: :"claude-opus-5-6",
  max_tokens: 16000,
  thinking: { type: "adaptive" },
  messages: [{ role: "user", content: "Solve: 27 * 453" }]
)

message.content.each do |block|
  case block.type
  when :thinking then puts "Thinking: #{block.thinking}"
  when :text then puts "Response: #{block.text}"
  end
end
```

The types are Symbols. A `:thinking` block exposes its content through `block.thinking`, and a `:text` block through `block.text`, so each branch calls a different accessor.